**Exercise with Solution: Classifying Stream Events in the Claude API C# SDK**

A stream from `client.Messages.CreateStreaming(parameters)` yields `RawMessageStreamEvent` values, and each kind of event is selected with a TryPick method.

**Problem 1.** From this list, identify the name that `RawMessageStreamEvent` lacks, and sort the others into two groups: `TryPickDelta`, `TryPickContentBlockStop`, `TryPickMessageStop`, `TryPickStart`, `TryPickContentBlockDelta`, `TryPickStop`, `TryPickContentBlockStart`.

**Solution.** The odd one out is `TryPickMessageStop`. TryPick names omit the `Message`/`Raw` prefix, so code that reaches for it should call `TryPickStop`. One group covers content block events: `TryPickContentBlockStart`, `TryPickContentBlockDelta` and `TryPickContentBlockStop`. The other group has no `ContentBlock` in its names: `TryPickStart`, `TryPickDelta` and `TryPickStop`.

**Problem 2.** Given a `RawMessageStreamEvent` named `streamEvent`, write the condition that prints its text, if it has any.

**Solution.** Two checks are needed, joined with `&&`:

```csharp
if (streamEvent.TryPickContentBlockDelta(out var delta) &&
    delta.Delta.TryPickText(out var text))
{
    Console.Write(text.Text);
}
```

The first call works on the event and picks a content block delta. The second works one level down, on `delta.Delta`, and picks the text delta, whose string is read from `text.Text`. Note which method comes first: the path to text begins with `TryPickContentBlockDelta`, although the shorter `TryPickDelta` has a similar name.